Running custom tool calls one after another is valid even when Claude returned them together in one turn. Launching them all at once with `asyncio.gather` or `Promise.all` is equally valid, as is mixing the two approaches. The Claude API leaves scheduling of multiple `tool_use` blocks to the application, apart from batches for the computer use and browser use tools, which must run in order. This freedom is part of the execution semantics of parallel tool use.